Back from a two-week trip, a florist finally signs off on her content calendar and wants the posts queued in HubSpot. Some of the planned dates may have slipped by while she was away.

The social-content-engine skill in Anthropic's small-business plugin tells Claude to check for that first. Before calling HubSpot's `POST /social/posts`, Claude compares each post's `scheduledAt` value, its scheduled time, against the current UTC time. The reason, per the skill, is that HubSpot rejects posts scheduled in the past with a validation error.

If a post's date has passed, Claude tells the owner and asks whether to skip or reschedule it. The skill's sample wording is: "The post scheduled for April 30th has already passed. Should I skip it, or reschedule it to next week?"